# Running a live test session: a timeline for two participants

Verifying an MCP tunnel in Claude Enterprise is a coordinated exercise. One member of your organization acts in claude.ai while an engineer stands by with `kubectl` access to the tunnel stack. An Owner must already have added the MCP server as a custom connector.

**Before the call.** The member opens their connector settings in claude.ai, finds the connector, and clicks **Connect** to sign in. Requests made ahead of sign-in may be logged with status `401`, which is expected.

**The call.** The member asks Claude to use one of the connector's tools and tells the engineer the time.

**The next 2 minutes.** The engineer reads the log of `mcp-proxy`, the stack's proxy. The `--since=2m` flag leaves out anything older, so a late run misses the call.

```bash
kubectl -n mcp-tunnel logs -l app.kubernetes.io/component=gateway \
  -c mcp-proxy --prefix --tail=-1 --since=2m | grep "request completed"
```

**Reading the output.** Locate the line whose `request_host` is the connector's hostname, such as `docs.abc123.tunnel.anthropic.com`. Its `status` is the answer that your MCP server gave.

| What you find | Conclusion |
| --- | --- |
| `200` or `202` at the time of the request | The tunnel works |
| `401` from before sign-in | Normal; look for the line of the tool call |
| A different status for the call | Find where the request failed |
| No line for the call | Find where the request failed |

**Extra rounds.** Ask the member to stay available if the tunnel runs on several clusters or hosts. The engineer reads the log on each of them, and the member repeats the call until every one has recorded a new line. The exception is a procedure that names a particular install to test.